An operations analyst is about to spend her afternoon tracing hundreds of work orders and part numbers that failed to match between two exports. Before that effort starts, one question matters: do both exports cover the same days? The data-consolidate skill in Anthropic's Claude for Manufacturing plugin checks for this gap, which it calls Class 7 (date-window mismatch), before it reports any other mismatch class. A window gap manufactures apparent mismatches across every key at once, and it explains most large mismatch counts. Reporting format drift (the same part with different punctuation) and orphan records (references to keys missing on the other side) on top of an unnoticed gap would send the analyst chasing problems that do not exist. The skill's order of work is window overlap first, then key shape, then genuine one-sided records.